`that session has not exited, but the connection to it was refused` is a Claude Code message about reaching another session. It states two things together: the other session hasn't exited, and the attempt to connect to it was turned away. The recommended response is to ask Claude to try again later.